**Comparing prompt sizes across models on the Claude API**

Before moving a code-review bot from Claude Sonnet 4.6 to Claude Fable 5.2, its maintainer wants to know how much larger the same pull-request diffs will look to the new model, and whether both models can be measured.

Both can. On the Claude API, token counting is available for the Messages API with all models, and it counts under the tokenizer of the `model` passed. Claude Fable 5.2 uses the tokenizer introduced with Claude Opus 4.7, which yields roughly 30 percent higher counts than models before Claude Opus 4.7, depending on content. With the Python SDK, the maintainer counts one request twice:

```python
import anthropic

client = anthropic.Anthropic()

for model in ["claude-sonnet-4-6", "claude-fable-5-2"]:
    response = client.messages.count_tokens(
        model=model,
        messages=[{"role": "user", "content": "Review this diff: ..."}],
    )
    print(model, response.json())
```

Comparing the two `input_tokens` estimates shows the difference. Cost and context-window planning should use the Claude Fable 5.2 figure.